**The `anthropic_beta_plugin_marketplace` Data Source: An Overview**

The Anthropic Terraform provider manages an Anthropic organization and its Claude Managed Agents resources as code. It is in public beta, so breaking changes may require configuration updates, and `anthropics/anthropic` is its only official source address. Among its data sources, which read existing objects into a configuration, is `anthropic_beta_plugin_marketplace`. It reads a single plugin marketplace, the container that Plugins live in.

One argument is required. `marketplace_id` is a string holding the marketplace's ID, which is prefixed `marketplace_`:

```hcl
data "anthropic_beta_plugin_marketplace" "example" {
  marketplace_id = "marketplace_..."
}
```

Two further arguments are optional: `betas` and `organization_id`. The first is a list of strings that are sent in the `anthropic-beta` header. These values are added to the provider's own `betas` setting, so the header carries both.

Nine attributes come back as read-only:

- `id`, which also carries the `marketplace_` prefix
- `name`, which is fixed for the marketplace's lifetime
- `created_at`, an RFC 3339 timestamp
- `owner`
- `source`
- `default_installation_preference`
- `sync_status`
- `last_sync_ended_at`
- `last_sync_read_sha`

Eight of these are strings, and `owner` is the one nested attribute. It identifies either the organization or the member whose personal plugin marketplace this is. `owner.organization` represents a marketplace that the organization owns, and the schema lists no fields beneath it. `owner.user` represents one member's personal marketplace and contains `user_id`, a string holding that member's User ID.